**Q: I noticed srt has a 10-second TLS timeout. Won't that cut off my long downloads? And can I change it while things are running?**

It won't cut them off. In Anthropic Sandbox Runtime (srt), `network.tlsTerminate.handshakeTimeoutMs` never times out a tunnel that is past its handshake. It closes a tunnel to be terminated that has not finished its TLS handshake within that many milliseconds of its CONNECT, including one whose client sends nothing, and the tunnel's slot is freed. The value is an integer from 100 to 600000, default 10000.

You can change it at runtime. Both this setting and `maxTunnels`, the cap on concurrently terminated tunnels, are read at each CONNECT, so `updateConfig` changes them for the tunnels that follow.